**What a pass from skill scanning means**

A pass from skill scanning in Claude Desktop on third-party (3P) means that the scan found no sign that the skill or plugin is malicious. It isn't a guarantee that the skill or plugin is safe. One reason is that a model performs the scan, and a program can read a file differently from the way the model does.